"Can we make it faster without making it dumber?" asks the product manager of a board-game rules helper, an app that answers players' disputes mid-game using the Claude API. The developer has ideas, such as trimming the long prompt or asking for shorter answers, but worries that each one could make rulings less accurate.

Claude Code offers a fitting tool through the Claude API skill. Running `/claude-api latency-optimize` in Claude Code tests changes that shorten an application's wait for the Claude API without lowering output quality. It also measures where the application waits, so the developer learns where the delay sits as well as which changes help. One condition comes first: Anthropic recommends engineering a prompt that works well without model or prompt constraints before attempting latency reduction. The developer therefore settles on rulings the team trusts, then runs the command.